Quality passes, cost is still high, and a bottom-up sweep of Claude model and effort settings stops at the lower tier without ever looking above it. The sweep has now missed a possibility: the tier above, at low effort, might solve more cases for less money. Measured cost bands of adjacent tiers overlap, which makes the omission unsafe. One added run covers the gap, the next-tier-up-at-low-effort probe.